An intern on a sell-side desk, Aisha, drafts a ten-line profit summary with sales figures pasted in as plain numbers. Her senior analyst says it is too thin and will break as soon as the sales forecast changes.

Step 4 (Build Income Statement) of the Task 2 workflow in the initiating-coverage skill sets a fuller standard. This skill ships in the equity-research plugin of Anthropic's financial-services repository. It tells Claude to create a full P&L (profit and loss statement) with 40-50 line items. Two placeholders in the template mark where figures are linked instead of typed:

```
REVENUE
[Link to Revenue Model tab]

COST OF REVENUE
[Link to COGS breakdown]
```

Revenue comes from the Revenue Model tab, and cost of revenue comes from the breakdown of COGS (cost of goods sold). With those links in place, a revised sales forecast carries through to the income statement.